Before spending money on a 300-case scoring run, the developer of a Claude-powered crossword clue generator wants some assurance that the number at the end will mean something.

An eval (a set of inputs, a way to run the app on each, and a way to grade each output) should pass a health checklist first. The checklist has five areas: task design, harness design, metrics hygiene, grader design, and whether the eval can detect the change she is trying to measure.

She uses it at up to three moments. While building a new eval, she treats each item as a construction requirement that the runner, grader and case set meet by default. If a teammate hands her an existing eval, the checklist is how she verifies it. And before the first full paid pass, she runs it once more against what she built.